An ERP analyst suspects that two spellings of a part number were merged in the morning figures, and he cannot see any note about it among the headline numbers.

He should expand "Data problems" on the short Operations page, which the morning-plant-pulse skill in the Claude for Manufacturing plugin produces for each production day. The section is collapsed and comes last among the content sections, just before the footer. It covers:

- waiting on a decision
- other gaps
- run assumptions
- part-number normalizations
- "Mismatched records · N", for classes 1–5 and 8 only
- integrity flags
- checked, nothing wrong

His question belongs under part-number normalizations. Every view that a normalization touched must also carry the Provisional label, which is checked before the page is written. When he reads the mismatch count, he should remember that it includes only classes 1–5 and 8.